Requests to a Claude Platform workspace can start failing as much as an hour after the event that caused the failure. That delay occurs when the workspace's customer-managed encryption key, once in effect, gets revoked or disabled. Successful API calls in the minutes after a revocation therefore don't show that the key still works. Teams running the beta Enterprise Frontier Safeguards program with such a key should expect failures once that period of up to an hour ends.